**What if a restricted Claude API call has to stay in the sandbox?**

*I've moved most calls out of our Managed Agents `limited` sandbox, but one uses another organization's credential and I can't relocate it. Any other route?*

Check whether you can trust the organization that owns that credential. In Claude Managed Agents (beta), this is the alternative for a call that can't leave a cloud sandbox with `limited` networking. Access tokens and API keys from trusted organizations don't count as another organization's, unless the call triggers a Claude Code routine. Look at the operation too, because some calls, such as deleting a memory store, fail with any organization's key. Don't substitute an API key or access token from the session's organization as a workaround.